`text.Text` holds the string of a streamed text delta in the Claude API C# SDK, and reaching it takes two checks on a `RawMessageStreamEvent`, one event of the stream. First, `TryPickContentBlockDelta` picks the content block delta event into `delta`. Second, `TryPickText` on `delta.Delta` picks the text delta into `text`.

```csharp
if (streamEvent.TryPickContentBlockDelta(out var delta) &&
    delta.Delta.TryPickText(out var text))
{
    Console.Write(text.Text);
}
```

The body runs only when both calls succeed.